Permanently closing an MCP tunnel by archiving it is a change, and not everyone who can see tunnels in the Claude Console may change them. These tunnels, in research preview on Claude Platform, carry traffic to privately hosted MCP servers. Someone with the developer role can look at a tunnel's details and browse the **MCP tunnels** page, but must hand the archiving to a colleague. That colleague needs the organization's admin role.